**Q: Can someone share an actual prompt for synthesizing customer feedback in Claude Cowork?**

Claude Academy's example, run with Claude pointed at a working folder of feedback files, is this:

```
Read this folder plus the #product-feedback Slack channel and the open Zendesk tickets tagged feedback. Cluster everything into 5 to 7 themes, count how often each shows up and how severe it is, pull the best verbatim for each, flag which map to a Linear roadmap item versus net-new, and write a one-page Voice of Customer brief for roadmap review.
```

"This folder" is the working folder holding exports and transcripts, and a "verbatim" is a direct customer quote. Add a connector for each tool you want Claude to use.